**Serving Claude Fable models or Claude Opus 5.6 without EFS on Bedrock**

*We run an EFS platform on Amazon Bedrock. Some tenants don't use EFS but want Claude Opus 5.6. Is a user profile enough, or is there another setting?*

There is one more setting, and it belongs to your AWS account. To serve Claude Opus 5.6 or Claude Fable models to end customers who don't use Enterprise Frontier Safeguards (EFS), set the account's retention mode to `aws_review`. Do this in every Region you use:

```bash
aws bedrock put-account-data-retention --mode aws_review --region us-east-1
```

These tenants need no Bedrock project. Their requests carry only the ID of their user profile, which identifies them to Anthropic. Any of their requests that are retained are stored and reviewed by Amazon.